**Four wrong assumptions about timing in Claude Managed Agents**

Each claim below sounds plausible and is false for Claude Managed Agents (beta, header `managed-agents-2026-04-01`). The first two concern `user.interrupt`, the event that stops a running agent. The last two concern the sandbox that holds a session's files and installed packages.

**"An interrupt always takes hold instantly."** Only a model response in progress stops immediately. While tool calls are running, the agent can take longer to apply the interrupt. During that gap the session reports `running`, and the interrupt's `processed_at`, the timestamp set when an event finishes processing, is still `null` (`None` in the Python SDK).

**"An interrupted turn has its own stop reason."** After the agent applies the interrupt, the stream shows the `user.interrupt` event and then, unless a running workflow run keeps the session busy, a `session.status_idle` event. The `stop_reason.type` on that idle event is `end_turn`, which is also the value for a turn that finished without interference. A `user.message` sent after the interrupt becomes the start of the agent's next turn.

**"Going idle wipes the sandbox."** The opposite happens. When a session goes idle, Claude Managed Agents checkpoints the sandbox and preserves its full state, from the filesystem and installed packages to the files the agent made.

**"A busy sandbox keeps its state indefinitely."** State is preserved for only 30 days after the sandbox is created, and no amount of activity moves that date. Past it, files and installed tools are unrecoverable, and resuming the session gives the agent a fresh sandbox. A workflow that relies on sandbox contents should have the agent write its important artifacts to outputs while the window is still open.